# Bundle Targets and the shape of `items`

A Bundle can be attached to a Slack channel or to a Slack workspace, and each such attachment is recorded as a Bundle Target. The Anthropic Terraform provider (`anthropics/anthropic`, public beta software) exposes these records through the data source `anthropic_beta_claude_tag_bundle_targets`, which returns the Bundle Targets belonging to one Bundle.

Results arrive in the attribute list `items`, which is read-only. Each element describes one Bundle Target through five attributes, all of type String:

- `created_at` gives the time the Bundle was attached.
- `id` is the identifier of the Bundle Target itself.
- `type` states which kind of target the record describes.
- `slack_channel_id` identifies the Slack channel the Bundle is attached to.
- `slack_workspace_id` identifies the Slack workspace the Bundle is attached to.

The `type` attribute has exactly two available values, "slack_channel" and "slack_workspace", matching the two kinds of place a Bundle can be attached. A configuration that treats channels and workspaces differently can check this attribute to tell them apart.

One distinction matters when working with channel attachments. The value in `slack_channel_id` begins with `slch_` and is the channel object's `id`. Despite its name, it is not Slack's `channel_id`, so a value taken from Slack as a `channel_id` should not be treated as the same thing as this attribute.